The international sales lead at a sportswear brand plans to enter a dozen markets and asks whether each added language will raise the translation bill, and whether regional versions of a language are available at all. Anthropic's case study of Reversia, a Claude-powered translation app for Shopify stores, answers both questions. Reversia supports 110+ languages, and that coverage includes regional variants. It applies no per-language surcharge, so the twelfth language carries no extra fee of its own. The same case study gives a measure of adoption as well: more than 100 brands use Reversia. The absence of a surcharge fits Reversia's wider pricing, which is a flat monthly subscription rather than a per-word rate.